Grant applications at a community theatre must be Word documents, and they must follow the theatre's own method for presenting budgets. The volunteer developer is unsure what has to be written and what already exists.

Claude Managed Agents offers two types of skill, meaning reusable, filesystem-based expertise for an agent. Pre-built Anthropic skills cover common document tasks (PowerPoint, Excel, Word, PDF) and are referenced by name, so Word is `docx`. Custom skills are ones created in your organization through the Skills API, referenced by `skill_id` plus an optional `version`. Only the budget method needs writing.

With the Python SDK's beta client:

```python
agent = client.beta.agents.create(
    name="Grant Writer",
    model="claude-opus-5-6",
    system="You draft grant applications.",
    skills=[
        {"type": "anthropic", "skill_id": "docx"},
        {"type": "custom", "skill_id": "skill_abc123"},
    ]
)
```

An omitted `version` defaults to `"latest"` on both types.